Each new city franchise of a home-cleaning quote service gets a dedicated AWS account, and each account calls Claude on Amazon Bedrock with an identifier for the customer being served. The onboarding runbook says to connect the new account to the company's Anthropic organization through self-service. With dozens more franchises signed, the developer wonders whether that step scales forever.

It doesn't. The identifiers are user profile IDs, and every AWS account that sends them to Bedrock must be linked to the organization that creates the user profiles. The Verification Portal limits how many accounts or projects you can link. After the limit is reached, the Anthropic account team is the way to link more, so the runbook needs that step. Launching an unlinked account isn't a workaround: IDs should come only from linked accounts, and a successful Bedrock response doesn't confirm that an ID matches one of your profiles.